To see Claude API token use per model, either as one total for a period or in daily buckets, group the organization's usage report by model and decide whether to send a bucket width. A request without a width yields a single row per model for the entire range:

```
GET /v1/organizations/analytics/usage
  group_by[]=model
  starting_at=<a UTC midnight>
  ending_at=<a UTC midnight>
  limit=1000
```

Adding `time_bucket_width=1d` gives the standard token profile. Place `starting_at` and `ending_at` on UTC midnights and keep `limit=1000`. This is the usage endpoint of the Usage and Cost Analytics API.